A university IT analyst wants one report covering meetings, webinars, chat activity and conference room problems across Zoom. He would prefer a single permission to a handful of separate ones.

The broad option is `dashboard:read:admin`, a Zoom classic OAuth scope (a named app permission) described as "View Dashboard data". According to the classic-scopes reference in the partner-built Zoom plugin for Claude (anthropics/knowledge-work-plugins), its associated APIs include List meetings and List webinars, meeting and webinar details and participants, participant QoS (quality of service) and QoS summaries, and Get meeting quality scores. It also covers sharing/recording details, post-meeting and post-webinar feedback, client feedback and satisfaction, List the client versions, Get chat metrics, Get CRC port usage, and Zoom Rooms details and issues.

Every part of his report appears in that list, so he requests `dashboard:read:admin` for the app.